**Q: Same Claude model, four languages, four spellings? How do I write `claude-opus-5-6` in each SDK?**

There are three spellings, because Python and TypeScript share one. In the Claude API quickstart, those two pass the model as the string `"claude-opus-5-6"`, while C# and Go use a constant that the Anthropic SDK provides:

- Python: `model="claude-opus-5-6"`
- TypeScript: `model: "claude-opus-5-6"`
- C#: `Model = Model.ClaudeOpus5_6`
- Go: `Model: anthropic.ModelClaudeOpus5_6`

The string separates its parts with hyphens, and both constants end in `5_6` with an underscore. Punctuation differs between the constants too. C# reaches the value through `Model` followed by a dot, whereas Go joins it into the single name `ModelClaudeOpus5_6` in the `anthropic` package.